**Q: Can I run my own code between Claude requests, or does every step in a chain have to be a model call?**

You can run your own code. A chaining workflow, which breaks a large task into sequential steps, lets you optionally do non-LLM processing between each Claude task. Non-LLM processing is any work done without the language model.

This makes chaining useful when outputs need to be processed or validated between steps. For example, after Claude writes an article that should have no emojis, your application can check the text before passing it to the next request. The processing is optional, so a chain can also hand one result from Claude straight to the following step.